A workshop facilitator wants participants to vote on sticky notes together during a call, without leaving the Zoom window, and would like her own graphics displayed in the meeting too.

Her developer would find three relevant guides in the use-case index of the `zoom-general` skill, which belongs to the partner-built Zoom plugin for Claude in the repository anthropics/knowledge-work-plugins. "In-Meeting Apps" is the starting point: it builds Zoom Apps that run directly inside meeting and webinar contexts. "Collaborative Apps" builds shared in-meeting app state and interactions, which is what a group vote needs. "Immersive Experiences" uses the Zoom Apps Layers APIs for custom in-meeting visuals, covering the graphics.

Their locations are `use-cases/in-meeting-apps.md`, `use-cases/collaborative-apps.md`, and `use-cases/immersive-experiences.md`. The skill's use-case table routes all three to the `zoom-apps-sdk` skill, adding `zoom-oauth` for in-meeting apps.